CodeRabbit found that plans from its Claude-based planning system could fail at either extreme of detail. Plans that were too granular went stale the moment the codebase shifted. Plans that were too high-level left room for the coding agent to fill in assumptions, which was the original problem the planning layer was meant to solve. According to Anthropic's May 27, 2026 article, finding the working level of abstraction took iteration, and CodeRabbit's eval harness made that iteration possible.